**Login scopes in the Anthropic Terraform provider**

A login works for either resource group in the Anthropic Terraform provider on the Claude API, depending on the OAuth scopes chosen at sign-in. The default scopes serve Claude Managed Agents resources, such as agents and vaults. Signing in with `--scope org:admin` serves organization resources, such as workspaces and service accounts. That option doesn't add to the defaults. It replaces them, removing the scopes that Managed Agents resources depend on.